An IT administrator at a design agency uploaded a whole folder to the company web server: a plugin catalog file plus a `plugins` directory beside it. Staff add the catalog to Claude Code with a link like `https://example.com/marketplace.json`, yet the plugins themselves never arrive.

That catalog is a marketplace, the list Claude Code installs plugins from, and adding it by link makes it URL-based. For this kind of marketplace, Claude Code downloads `marketplace.json` and nothing else. It doesn't request plugin files from the server by relative path. An entry whose `source` is `./plugins/my-plugin` therefore refers to a directory that was never fetched to the user's machine, even though it sits on the server. The administrator must give each entry a source Claude Code can fetch independently, such as a GitHub repository, or host the marketplace in git and share the repository URL.